To confirm where a Claude request was really served, look at the response rather than the request. The Messages API reports the location beside the input and output token counts, for example `{"usage": {"input_tokens": 25, "output_tokens": 150, "inference_geo": "us"}}`. The field is `inference_geo` within `usage`. In the Anthropic Python SDK, where `response` is the result of `client.messages.create`, printing it takes one line:

```python
print(f"Inference geo: {response.usage.inference_geo}")
```